A ticket titled "Update everything for Anthropic's rename" has been estimated at two weeks by the team behind a dog-walking scheduler. They assume new endpoints, new header names, renamed environment variables, and replacement SDK packages.

None of that work was needed. When Anthropic unified its developer offerings under the Claude brand on September 16, 2025, the updates were to naming and URLs across the platform and documentation, while developer interfaces remained the same. Four things were named as unchanged:

- API endpoints
- headers
- environment variables
- SDKs

Existing integrations continued working without any changes, so the scheduler's Claude API code could stay exactly as it was. What remained of the ticket was human-facing text, such as replacing "Anthropic Console" with "Claude Console" (platform.claude.com) in the team's internal notes.